With only one client that brings its own storage, the owner of a dog-training advice app sees no reason to write provisioning code. A kennel chain's bucket is already registered, and she wants to finish the job by clicking through a form.

The Claude Console handles this for Enterprise Frontier Safeguards (EFS) on Claude Platform. As an Organization Admin, she opens the Workspaces page, follows **Create workspace**, and selects:

- **Use this workspace exclusively for one of your customers**
- **Enterprise Frontier Safeguards**
- The kennel chain's bucket, for both storage settings
- The kennel chain's key, if there is one

Two of these choices deserve a second look before she submits. The workspace's customer can't be changed or removed later, and attaching a key is permanent. These steps are for a new workspace; a customer that already has a linked workspace follows a separate procedure.